Storage is the only thing a museum audio guide startup has customized: its data sits in buckets that it owns. A developer wants an alert when a bucket has trouble, sends a request to register an alert URL, and gets a `404`.

The request went to organization webhooks, the Claude API beta (header `webhooks-2026-10-07`) that sends events about an organization to a URL. Requests return a `404` while the feature is off for the organization, and having only customer-owned storage doesn't turn it on.

Among organizations without HIPAA readiness, one that can use customer-managed encryption keys already has organization webhooks. Every other one, the audio guide startup included, has to contact its Anthropic account team and request access. An organization with HIPAA readiness enabled can't use the feature at all. The developer's next step is a message to the account team.